**Worked example: a stock-level tool for Claude in C#**

A warehouse assistant needs to ask an HTTP service how many units of a product remain. In Anthropic's C# SDK, the beta tool runner can execute that lookup whenever Claude requests it. `FetchStockLevel` below is the application's own method.

```csharp
var client = new AnthropicClient();

var stockTool = new BetaRunnableTool
{
    Name = "get_stock",
    Definition = new BetaTool
    {
        Name = "get_stock",
        Description = "Get the units in stock for a product code.",
        InputSchema = new InputSchema
        {
            Properties = new Dictionary<string, JsonElement>
            {
                ["sku"] = JsonSerializer.SerializeToElement(new { type = "string" }),
            },
            Required = ["sku"],
        },
    },
    Run = async (toolUse, cancellationToken) =>
    {
        try
        {
            return await FetchStockLevel(toolUse.Input["sku"].GetString()!, cancellationToken);
        }
        catch (HttpRequestException ex)
        {
            throw new BetaToolError($"Stock service unavailable: {ex.Message}");
        }
    },
};

var runner = client.Beta.Messages.ToolRunner(
    new MessageCreateParams
    {
        Model = Model.ClaudeOpus5_6,
        MaxTokens = 1024,
        Messages = [new BetaUserMessageParam { Content = "How many of A-113 are left?" }],
    },
    [stockTool]
);

Console.WriteLine(await runner.RunUntilDoneAsync());
```

`BetaRunnableTool` pairs a description with behavior. `Definition` holds the name, description and input schema, in which each property is a serialized `JsonElement` and `Required` names the mandatory fields. `Run` is the async delegate that does the work. The tool list is the second argument to `ToolRunner`, and `RunUntilDoneAsync()` carries the loop to its end.

When the service call fails, the thrown `BetaToolError` reaches Claude as a `tool_result` with `is_error: true` and the chosen text. The catch block is also the spot for logging if you must examine the failure first.

Suppose the team later wants prompt caching on the result. Adding `cache_control` before the result is appended is not currently supported in C#, since the runner builds the `tool_result` block internally with no hook to alter it. Go shares the restriction on the outer block, though a Go handler may set `cache_control` on the inner content blocks it returns.